**Could someone list the numeric, charting and helper packages already in the Claude API's code execution container? I need symbolic algebra and time zone handling in particular.**

Both needs are covered: sympy is there for symbolic math and pytz for time zones. The container, which runs Python 3.11, has these libraries pre-installed:

- **Data science:** pandas, numpy, scipy, scikit-learn, statsmodels
- **Visualization:** matplotlib, seaborn
- **Math:** sympy, mpmath
- **Utilities:** tqdm, python-dateutil, pytz, sqlite3

A separate group of file-processing libraries, including openpyxl and pypdf, is installed as well. Plan around what is already present, since the code execution container has no internet access and no other packages can be installed at runtime.